**Q: Our team moved to a different Claude Console workspace. I'd like to keep my existing `ant` profile name rather than create a new profile. What's the sequence?**

It takes two commands in the `ant` CLI: change the profile's workspace setting, then sign in again under the same profile.

```bash
ant profile set workspace_id wrkspc_01... --profile other-ws
ant auth login --profile other-ws
```

The first command stores the new workspace ID in the profile config. The second mints a token for that workspace, and you need it because credentials issued before the edit aren't rebound. Signing in with `--profile` also makes `other-ws` the active profile, the one used by commands that don't name a profile. If you normally work under `default`, switch back with `ant profile activate default`.